**Which warehouse servers still lack an MCP URL?**

Three of the four included warehouse servers in Anthropic's Data Analyst plugin are only placeholder entries whose MCP URL is not yet configured: Snowflake, Databricks and Definite. The fourth included server, BigQuery, is listed without that warning. Beyond the included set, the plugin's `CONNECTORS.md` names Redshift, PostgreSQL and MySQL as other options. All seven fall under the data warehouse category, which the plugin's files refer to as `~~data warehouse`. The plugin is part of the GitHub repository anthropics/knowledge-work-plugins.